**Questions and Answers: Collection and Item Paths in the Zoom Phone API**

*What pattern recurs across Zoom Phone resources?*
In the Phone endpoint inventory of the partner-built Zoom plugin (anthropics/knowledge-work-plugins), many resources have a collection path for listing (GET) and adding (POST), plus an item path ending in an ID for reading (GET), updating (PATCH) and deleting (DELETE).

*Which resource shows it most plainly?*
Emergency Addresses has exactly these five operations. `listEmergencyAddresses` and `addEmergencyAddress` use `/phone/emergency_addresses`. `getEmergencyAddress`, `updateEmergencyAddress` and `deleteEmergencyAddress` use `/phone/emergency_addresses/{emergencyAddressId}`.

*Do firmware update rules follow it?*
They do. `ListFirmwareRules` and `AddFirmwareRule` use `/phone/firmware_update_rules`, while `GetFirmwareRuleDetail`, `UpdateFirmwareRule` and `DeleteFirmwareUpdateRule` use `/phone/firmware_update_rules/{ruleId}`. The tag adds GET `/phone/firmwares` (`ListFirmwares`), which lists updatable firmwares.

*How do group call pickup objects compare?*
Their shape is the same: `listGCP` and `addGCP` on `/phone/group_call_pickup`, then `GetGCP`, `updateGCP` and `deleteGCP` on `/phone/group_call_pickup/{groupId}`.

*What does PATCH do on a fax log?*
On `/phone/fax/logs/{faxLogId}`, PATCH updates the read status (`UpdateFaxLogReadStatus`). GET returns details (`GetFaxLogDetails`) and DELETE removes the log (`DeleteFaxLog`). The fax file is downloaded with GET `/phone/fax/logs/{faxLogId}/file/{fileId}` (`Downloadfaxfile`).

*Where does the pattern break?*
Account-level inbound block rules place DELETE on the collection. GET, POST and DELETE all use `/phone/inbound_blocked/rules` (`ListAccountLevelInboundBlockRules`, `AddAccountLevelInboundBlockRules`, `DeleteAccountLevelInboundBlockRules`). The item path `/phone/inbound_blocked/rules/{blockedRuleId}` is listed only with PATCH, which updates one rule (`UpdateAccountLevelInboundBlockRule`).